**Q: We use `claudeAiImport.automatic3pImport` on our third-party (3P) Claude Desktop deployment. Do Cowork projects come across with their folders, or do people have to reconnect everything?**

Claude Desktop v5.1231.0 (2026-11-10) changed `claudeAiImport.automatic3pImport` to keep Cowork projects' descriptions and folders, as well as Cowork sessions' folders. With that release, the folders are connected again without asking the person, so Cowork can read and change the files in them as it could before the move. Nobody is prompted to approve the reconnection. The change doesn't reach backwards: copies made by earlier versions don't get their descriptions or folders back.